The user profile that covers a whole application for Enterprise Frontier Safeguards (EFS) has a usage restriction on Claude Platform: use it only with the key and bucket that you hold. Holding them is one of the two conditions for this path in the first place, alongside a No answer to the question about your end users. A different key or a different bucket falls outside what the profile should be used with.